**After re-enabling the Compliance API I can see `anthropic_access` events from the days it was off, but nothing else from those days. Bug?**

No, that is the expected behavior. Access Transparency events, which record someone at Anthropic viewing your data, are handled differently from the rest of the Activity Feed. Anthropic continues to record them while the Compliance API is off. You can't read them during that period, but they become readable as soon as the Compliance API is back on, which is why yours appeared.

Your organization's other activity isn't recorded while the Compliance API is off. Nothing was stored for those days, and it can't be recovered later.